A buyer for a lighting store has just received a supplier's technical sheet for a desk lamp. She pastes it into the chat with her shop's back-office assistant and asks for the product page to be updated. The sheet covers some details and says nothing about others.

The catalog-listings skill, which belongs to the merchant agent in Anthropic's anthropics/commerce-agents repository, gives Claude two jobs when an operator pastes a spec sheet or note. One is to put its facts into the listing in the brand voice. The other is to list the fields that the pasted material does not cover as open questions, in the same reply. The skill counts a merely likely value as a fabrication, so those gaps are raised with her and not guessed. She gets the rewrite and the questions together.